Between sending a prompt to Claude and the generation of the response's opening token, there is a measurable gap. Consider a coding helper that streams its answers, meaning the response begins arriving before it is finished. Its developers want the tool to feel responsive, so this initial gap is particularly relevant to them. The latency metric that records it is time to first token, abbreviated TTFT.